**An old running result still sets the rules**

An hour ago a slow call was answered with `"status": "running"`, and it has long since finished. That result remains in `messages`, so the Claude API still demands the declaration that async tools rely on: the wait tool, `wait_20261101`. A late result, meaning output sent afterward for such a call, triggers the same demand. Don't postpone the declaration until it's needed, since editing `tools` mid-conversation affects both prompt caching and preserved thinking. On a model that supports async tools, send it from request one and wherever `tools` appears afterward.